**Q: I'm in IT and new to this. What do I get for a company-wide rollout of Claude Desktop if we go through our cloud provider?**

Anthropic's announcement of June 22, 2026, covers Claude Desktop on AWS, Google Cloud, and Microsoft Foundry. It says IT teams can keep inference, meaning the running of the model, inside their own environment across products. For deploying organization-wide, it lists four things: per-user single sign-on (SSO), policy templates for mobile device management (MDM), an offline installer option, and a Microsoft 365 (M365) connector that can run entirely on the device. The products involved are chat, Claude Cowork, and Claude Code, which now come in one app.